To stop an agent from marking work as passing before it has looked at any evidence, a harness can set each criterion to `false` at the outset and let a hook enforce the rule. In Claude Code, the pair `hooks/track-read.sh` plus `hooks/verify-gate.sh` does this job, and a `PreToolUse` callback plays the same role in the Agent SDK. The repo anthropics/cwc-long-running-agents names this primitive the Default-FAIL contract.